**I get a `404` when I request tags for a claude.ai project, yet a colleague has it open right now. It clearly isn't deleted. What's happening?**

The project may be protected with trusted devices. In the new projects experience, a project can be restricted so that people use it only on a device that they registered as trusted. An Admin API key has no tie to any device, so the beta project tag endpoints answer requests for that project's tags with the same `404` error that a deleted project produces.

The tags aren't lost; the project keeps them. You can't confirm the cause programmatically, though, because no API reveals which projects are protected. Avoid treating every `404` as proof of deletion.